**Q: How do the `session` and `bar-prep-questions` commands connect to the study plan in the law-student plugin?**

In the claude-for-legal law-student plugin, the two commands connect to the study plan in `study-plan.yaml` as follows. `/law-student:session` takes a subject and a number, and it writes its results to the plan's `session_history`, the log of completed sessions that the study-plan skill uses to adapt:

```
/law-student:session <subject> <n>
```

`/law-student:bar-prep-questions` reads the plan to learn which subject is scheduled for today. That fits a stated purpose of the study-plan skill, which is to give other skills a shared schedule so the student isn't asked what to study each time a session opens.